Claude Tag has no ability to add a person to a Slack channel, and Claude doesn't decide whether someone it mentions gets notified. Slack does have a prompt that offers to invite or notify a person who isn't in the channel, but it appears only for messages a user types and never applies to messages Claude posts. Anyone who wants a colleague to follow a thread Claude is working in should send the invitation themselves.